A homework-feedback tool for teachers reads its settings from a file. In the field for the workspace, a developer typed the workspace's friendly name. Calls to the Claude API now return status 400, type `invalid_request_error`, with this message:

```
anthropic-workspace-id header must be a valid workspace ID.
```

The `anthropic-workspace-id` header tells the Claude API which workspace a request uses, and this error means that the value sent isn't a valid workspace ID. A name doesn't qualify. An ID looks like `wrkspc_01AbCdEfGhJkLmNpQrStUvWx`.

To correct the setting, she opens the Workspaces page in the Claude Console (`platform.claude.com/settings/workspaces`) and copies the value from the **ID** column. The message text separates this failure from the other 400 `invalid_request_error` about the same header, which an organization-scoped key gets when the header is missing.